**Runbook: leaving a Claude API latency search running while you travel**

Use this when you hand `/claude-api latency-optimize`, the subcommand that looks for ways to shorten the time per completed task, a message like "I'm on a flight for three hours, spend at most forty dollars."

**Before leaving**

1. Name the amount. It is consent to spend up to that figure and no further. The three hours are a limit as well.
2. Read the opening note. It says what the run will do, which credential variable and base URL its calls use, and what you will find. It asks nothing; assumptions go in the report.
3. Decide whether production may become more expensive. The forty dollars pays for measuring only. Unless you name a per-task cost limit or say speed at any price, the limit is no extra cost per task.

**What to expect on return**

| Setup | Outcome |
|---|---|
| Budget and an eval (a check that quality held) | A measured search cut to fit the money; a small budget yields directions with rough sizes, and says so |
| Budget, no eval | Timings for the changes most likely to matter, plus the cheapest quality check the project allows; directions, not wins, each labeled "quality not checked" |
| No budget | All unbilled work done, with the paid part left as one step to approve |

Your application's files are left as they were, and changes come back as patch files.

**If the project has no eval and can't get one yet**

Options least likely to change the answers are listed first, though none is safe unchecked. Placing old and new outputs side by side on a sample of real inputs is a cheap check. Shipping an unchecked change is your decision, and the "quality not checked" label follows it onto the diff, the report and any commit message.